# Identity, secrets and approval in Claude Code 2.1.81 and 2.1.83

Claude Code deals with websites, MCP (Model Context Protocol) servers, plugins and child processes. Two releases in March 2026 changed what each of these parties saw or handled.

Websites gained a name to look for. In version 2.1.83 (March 25, 2026), `WebFetch`, the tool that retrieves pages, began identifying as `Claude-User`. Site operators could recognize that traffic and allowlist it in `robots.txt`.

MCP servers that use OAuth gained another route. Some servers have no Dynamic Client Registration, and version 2.1.81 (March 20, 2026) updated MCP OAuth to support Client ID Metadata Document (CIMD / SEP-991) for them.

Child processes could be given less. Setting `CLAUDE_CODE_SUBPROCESS_ENV_SCRUB=1`, introduced in 2.1.83, removed Anthropic credentials and cloud provider credentials from subprocess environments. Three kinds of subprocess were covered: the Bash tool, hooks and MCP stdio servers.

Plugins received a way to collect their own secrets. With `manifest.userConfig` available externally in 2.1.83, a plugin could ask for configuration at enable time. Values flagged `sensitive: true` were kept in the macOS keychain, or in a protected credentials file on other platforms.

Approval could travel to another device. The `--channels` flag, a research preview from 2.1.80 (March 19, 2026), let MCP servers push messages into a session. Version 2.1.81 added a permission relay to it: a channel server that declared the permission capability could forward tool approval prompts to the user's phone. Version 2.1.83 then disabled `AskUserQuestion` and the plan-mode tools whenever `--channels` was active.